A sudden jump in an eval score for a Claude API prompt may be arithmetic error and not progress. A sum may have been reported where a mean belonged, or values counted per repetition may have been confused with values counted per case. An aggregate field alone is therefore not to be trusted for reporting. Go back to each case's `grade` value and rebuild the total; the result is acceptable when the headline recomputes from raw rows.